A streaming transporter is an HTTP client, handed to Anthropic's PHP SDK for a request, that passes data along as it arrives. Claude Managed Agents (under the SDK's `$client->beta` namespace) needs one for the session event stream. That stream is open-ended, and PHP's default PSR-18 client buffers the response, so a `streamStream()` call made through the default client never returns. A Guzzle client created with streaming turned on serves as the transporter:

```php
$streamingClient = new GuzzleHttp\Client(['stream' => true]);
```